Customers of a bike-share company ask a chat assistant how many bikes are free at a dock. The Java backend, written for Claude Opus 4.8, compels the model to run the dock-lookup tool each time so that it never guesses.

That compulsion isn't available on Claude Opus 5.6, where a tool call can't be forced. The Messages API field `tool_choice` takes only two types for this model: `auto`, which is the default, and `none`. Sending another type can return a 400 error. The developer should leave the type at `auto` and ask for the call in the prompt, with an instruction such as "Call the dock-lookup tool before stating availability."

When searching the code for the old setting, look for the SDK's spelling. Java and PHP name it `toolChoice`, while C# and Go name it `ToolChoice`.